`page` is an optional string query parameter of the List Compliance Group Members endpoint in the Claude API (`GET /v1/compliance/groups/{group_id}/members`). It carries a pagination token, copied from the `next_page` field of a previous response, and retrieves the next page of results. Clients should treat the token as an opaque string. They should not try to parse it or interpret what it contains, because the format may change without notice.